Four steps occur when two interceptors, one that logs and one that times, handle a Claude request on the same Anthropic SDK client. The logger runs its outbound code, the timer runs its outbound code, the timer runs its return code, and the logger runs its return code last. That sequence results from registering the logging middleware first and the timing middleware second. Because each middleware wraps the one registered after it, both of the timer's steps fall between the logger's two steps.